A perfect score on a search eval for a Claude API agent may hide the fact that the agent never decides anything. If all the test prompts call for a search, an agent that judges each request and one that searches indiscriminately get the same result. Adding prompts where searching is the wrong move is what tells them apart. Claude Platform's eval health checklist requires this pairing of should-search and should-not-search cases under the name both-directions coverage.